**Decision Guide: Picking a Chunking Strategy for RAG with the Claude API**

Chunking is the step of a Retrieval Augmented Generation (RAG) pipeline that breaks documents into pieces for retrieval into prompts. The main approaches are size-based, structure-based and semantic-based, with sentence-based chunking serving as a practical option in between. These questions narrow the field.

**Do you control how the documents are formatted?** If so, as with internal company reports, structure-based chunking gives the best results. It splits at headers, paragraphs and sections.

**Are the documents mostly ordinary text?** Sentence-based chunking, which gathers whole sentences into groups, is a good middle ground for most of them.

**Is the content mixed, or does it contain code?** Size-based chunking cuts text into equal lengths and is the most dependable fallback, since no content type defeats it.

**Is relevance worth extra computation and engineering?** Semantic-based chunking is the most sophisticated choice. It separates the text into sentences, applies natural language processing to judge how closely consecutive sentences relate, and forms chunks out of the related groups. The chunks it yields are the most relevant, but it is computationally expensive and harder to implement than the alternatives.

**Is the priority a production pipeline that keeps working?** Size-based chunking with overlap, where each chunk shares some characters with its neighbors, is often the go-to choice in production. It is simple, reliable and suits any document type. Its results may be imperfect, yet it consistently delivers reasonable chunks that won't break the pipeline.